Sofia is on call for a travel booking site when its Claude-powered helper starts having requests rejected. That puzzles her: the requests read mostly from the cache, and the company's overall input limit still has room.

A workspace limit of type `input_tokens_per_minute` can cause exactly this in the Claude API. That type counts every input token, cache reads included. On current models, the organization's input-token limit usually has the type `input_tokens_per_minute_cache_aware`, which does not count cache reads. Since a workspace limit applies alongside the organization's, the workspace limit can reject cache-heavy requests while the organization's limit has capacity left.

She can list the workspace's limits, then set or clear the override for one rate-limit group:

```
GET /v1/organizations/workspaces/{workspace_id}/rate_limits
POST /v1/organizations/workspaces/{workspace_id}/rate_limits/{rate_limit_id}
```